A Claude Managed Agents (beta) scheduled deployment can pause itself when a resource it references is unusable, such as an archived environment or an archived or missing vault. The cron trigger writes a failed run record first. Getting the schedule going again means repairing that resource, or pointing the deployment at a different one, and then unpausing. The cause is visible in `paused_reason.error.type`, which repeats the run's `error.type`: for these examples, `environment_archived_error`, `vault_archived_error` or `vault_not_found_error`.